**What are the naming rules for keys in MCP's `_meta`? I was planning to use `example.com/` as my prefix.**

Use `com.example/` instead, since the Model Context Protocol (MCP) specification 2026-07-28 says prefixes SHOULD use reverse DNS notation. A key in `_meta`, the metadata field on MCP messages, has two segments: an optional prefix and a name.

A prefix, if present, MUST be a series of labels separated by dots and followed by a slash. Each label MUST start with a letter and end with a letter or digit, and its interior can contain letters, digits or hyphens.

The name, unless empty, MUST begin and end with an alphanumeric character (`[a-z0-9A-Z]`). In between, it MAY contain hyphens, underscores, dots and alphanumerics. Avoid prefixes whose second label is `modelcontextprotocol` or `mcp`, because those are reserved for MCP use.